An access-review report for a genealogy-research assistant pulls member roles through the Admin API, and one value puzzles the developer because no role in the Claude Console has that name:

```
workspace_restricted_developer
```

It is the Admin API's name for the Workspace Limited Developer role on Claude Platform. Like a Workspace Developer, such a member can create and manage API keys and use the API. The difference shows up in the Claude Console, where the member cannot:

- download or delete files on the Files page
- open or start sessions for Claude Managed Agents
- open memory stores for Claude Managed Agents
- manage deployments for Claude Managed Agents

The report should label these as Console-only limits. They help prevent accidental viewing of session content and are not a security control, since an API key or `ant auth login` gives the same access that a Workspace Developer has.